# README: internal module for Claude Tag Slack channels

This module wraps `anthropic_beta_claude_tag_slack_channel`, the resource in the `anthropics/anthropic` Terraform provider that handles a channel's setup, settings and removal.

## Who can use it

Only Claude Enterprise organizations. The Claude Tag API behind the resource is a beta restricted to them.

## What callers do not configure

The module has no input for the `experimental-claude-tag-2026-10-21` beta header, because the provider adds it to requests itself. Callers remain subject to the Claude Tag API's setting values, rate limits and error codes, exactly as direct API users are.

## What the module leaves alone

The module never declares `reply_mode`. A channel's reply mode keeps its current value when omitted, so whatever is stored stays in place across applies. This is specific to `reply_mode` and should not be assumed for the settings below.

## What the module overwrites

Five settings follow the configuration on every apply: `enabled`, `instructions`, `model`, `environment_id` and `guest_policy`. If someone changes one in claude.ai or in Slack, the next apply undoes the change, putting back a declared value or clearing a setting that the configuration omits.

## Letting people own a setting

To let manual edits to one of those five persist, name it under `ignore_changes` in the channel resource:

```hcl
lifecycle {
  ignore_changes = [settings.instructions]
}
```

With this block, instructions edited in claude.ai or Slack survive later applies. It has no effect on the first apply, which still clears an omitted setting on a channel that is already set up.